**Where a managed hook's script keeps its data on a remote machine**

A script that needs a data folder, after its plugin hook moves into Claude Code managed settings for Claude Desktop SSH sessions, should make its own folder under `$HOME`. Never base the hook's decision on what is stored there, since the files are open to change by users. This home folder stands in for the plugin's `${CLAUDE_PLUGIN_DATA}` variable, and any argument in the hook that includes that variable gets removed.